**I moved my calls to `client.beta.models`. They return the same `ModelInfo` type as before, right?**

They don't. The Models methods in the beta namespace of the Claude SDKs give back `BetaModelInfo`, while `ModelInfo` comes from the non-beta Models methods. Ruby developers see the full names `Anthropic::Beta::BetaModelInfo` for the beta calls and `Anthropic::ModelInfo` for the regular ones.

This matters when upgrading to API version `2026-10-21`, because the non-beta methods stop accepting `betas` and any call that sends beta headers has to move to `client.beta.models`. After moving a call, check the variables, function parameters, and type annotations that receive its result, and update those declared as `ModelInfo`.